**Design note: keeping a long-running Claude API agent within its context window**

*Situation.* Our research assistant holds long conversations and calls search tools often. Part of the traffic runs on a Claude 4.6 model, and part still runs on a model earlier than Claude 4.5. Conversations on both routinely approach the context window, the cap on history plus new output.

*Measure first.* Before each send, the service asks the token counting API for an estimate of token usage. That estimate tells us whether a request is likely to stay inside the limit.

*Claude 4.6 path.* We adopt server-side compaction, the feature intended for conversations that regularly near the limit. The server writes a summary of earlier turns automatically, and the conversation goes on past the point where the window would have ended it. Compaction is in beta, and its availability covers Claude 4.6 and later models plus Claude Mythos Preview.

*Finer control.* Context editing provides strategies for more specialized cases. Tool result clearing drops old tool results in agentic workflows, which matches our accumulated search output. Thinking block clearing manages thinking blocks from past turns. We would confirm model support before using either one.

*Older model path.* This model falls outside compaction's availability. It also treats overflow more strictly: when input tokens and `max_tokens` together exceed the window, the API returns a validation error. We will send the `model-context-window-exceeded-2025-08-26` beta header on this path. With that opt-in, the request is accepted, and generation that reaches the limit stops with `stop_reason: "model_context_window_exceeded"`, the default behavior on Claude 4.5 models and newer.